# How to Compare Costs Across Claude Opus Versions

Claude Opus models fall into three price groups. These steps turn Anthropic's listed rates, in USD per million tokens (MTok), into a comparison for one workload.

**1. Find the group for each candidate.** Cache writes store a prompt prefix in the prompt cache, and hits read it back.

- Claude Opus 5.6 and Opus 5.5 are the least expensive: $4 input and $20 output, with cache writes at $5 (5-minute) or $8 (1-hour) and hits at $0.20.
- Claude Opus 5, Opus 4.8, Opus 4.7, Opus 4.6 and Opus 4.5 sit in the middle: $5 input and $25 output, with writes at $6.25 or $10 and hits at $0.50.
- The retired Claude Opus 4.1 and Opus 4 list $15 input and $75 output, with writes at $18.75 or $30 and hits at $1.50.

**2. Multiply each token category by its rate.** Take 10 million uncached input tokens, 50 million cache hit tokens and 2 million output tokens. Claude Opus 5 costs $50 + $25 + $50 = $125. Claude Opus 5.6 costs $40 + $10 + $40 = $90. The same counts at Claude Opus 4.1 rates give $150 + $75 + $150 = $375.

**3. Check which tokenizer produced the counts.** Claude 4.7 and later models, along with Claude Mythos Preview, use a newer tokenizer that helps their performance but splits the same text into approximately 30% more tokens. Claude Sonnet 4.6 and earlier models use the previous one. Counts measured with the previous tokenizer need raising before they are priced on Claude Opus 4.7 or later, by an amount that depends on content and workload shape.